# Troubleshooting Claude Tag Bundle credentials

These entries cover credentials that a Claude Tag Bundle holds so that Claude can call outside services from Slack. They apply to the Claude Tag API, a beta for Claude Enterprise organizations only.

**The credential was created, but Claude can't use the service.** Creation succeeds without any check of the secret, since the API doesn't try it against the service. The real test is to wait about a minute and ask Claude to use the service in a channel where the Bundle is attached. Confirm the attachment too: each Slack channel or workspace where Claude should use the credentials needs the Bundle attached.

**Reads work, but changes don't.** Check the scopes on the Enterprise Admin API key in `ANTHROPIC_API_KEY`. The `read:claude_tag` scope covers reading, and making changes needs `write:claude_tag`. The Bundle's `capp_` ID and the general Claude Tag API prerequisites are required as well.

**One particular credential can't be updated or deleted.** Look at its `read_only` field (`readOnly` in Java and PHP, `ReadOnly` in C# and Go). A value of `true` marks a credential that the API can't update or delete, such as one whose type the API can't add.

**The stored secret can't be read back.** This is by design. No Claude Tag API response contains the secret, and Claude Tag doesn't pass it to Claude either.

**Claude saw the secret anyway.** Claude reads the responses of the outside service. A service that repeats the secret in a response exposes it to Claude.

**No credential type matches the service.** A service with an OAuth sign-in, a client secret, or another method needs a connector, added to the Bundle in claude.ai. A service that takes no credential needs only its host allowed. GitHub access comes from adding repositories to the Bundle.